Six department heads have asked Amara, the operations director, to switch on Claude Tag (Claude working in Slack channels) for everyone by Friday. She worries about surprises in spend and behavior.

The recommended rollout sets the organization's spend ceiling once and then widens a channel at a time, in rings. Ring one is a single pilot channel that her own admin team lives in, where they will notice every quirk. Ring two is one team with real work in its channel and its own instructions. Ring three is everyone who asks.

During the first week Amara checks the Usage page for spend by channel and the Activity page (which opens for Owners) for what's scheduled, or asks Claude Tag in the channel what it has been working on. She widens to ring two only after those checks and the day-one setup have become dull.